**Q: Peer benchmarking without consultants. How did Montgomery County Food Bank do it?**

President and CEO Scott Burns downloaded public Form 990 filings, the financial statements nonprofits publish, from local peers and from similarly sized food banks across the country. Claude compared government funding against donor funding, pounds distributed, meals and fundraising efficiency. According to the Claude case study, this replaced work that would have gone to outside consultants and gave the board a view beyond year-over-year growth. Burns then ran the same comparison event by event to decide where staff time returns the most. He said, "The great thing about what Claude is doing is that it makes it very data driven."